**The `https://ai.mongodb.com/v1/embeddings` endpoint**

`https://ai.mongodb.com/v1/embeddings` is the URL of the Atlas Embedding and Reranking API that returns Voyage AI embeddings over HTTP. A request carries two headers, `Content-Type: application/json` and `Authorization: Bearer $VOYAGE_API_KEY`, where the variable holds a model API key from MongoDB Atlas. The JSON body below supplies the texts in `input`, the `model`, and the `input_type`.

```bash
curl https://ai.mongodb.com/v1/embeddings \
  -H "Content-Type: application/json" \
  -H "Authorization: Bearer $VOYAGE_API_KEY" \
  -d '{
    "input": ["Sample text 1", "Sample text 2"],
    "model": "voyage-4",
    "input_type": "document"
  }'
```

Atlas keys scoped to a geography use that geography's endpoint instead.